A Claude Messages API response whose `text` is just `C`, when the full answer reads `The answer is (C`, is working as intended if the request's last message was an `assistant` message containing `The answer is (`. Claude Opus 4.5 continues from that text, and only the new part comes back. The application rebuilds the whole by joining the two pieces. That final `assistant` message is a prefill, accepted on non-retired Claude 4.5 and earlier models.